Per-user logic has to live in the app itself when a Swift app authenticates to Claude by attestation, since the proof concerns which app is calling and says nothing about who is using it. The credential involved lasts 1 hour, is limited to the developer's workspace, and can do nothing beyond sending messages and counting tokens. This is the access token that Anthropic issues through App Attest, the mechanism behind `.appAttest` in the beta Claude for Foundation Models package.